**Halting a script aimed at the wrong folder**

Midway through a bulk rename, Sofia realizes she pointed Claude at the wrong package of her monorepo. A script that Claude wrote is already working through files, and she wants it to end now.

How she stops it in Claude Code's Code Mode, the experimental feature in which Claude writes JavaScript that makes tool calls, depends on timing. While Claude is responding or waiting for the code, she presses `Esc`. If the code is in the background and Claude has finished responding, she runs `/tasks` in the session, selects the running task, and presses `x`.

Stopping the code may leave other work alive. Subagents, shell commands, and MCP calls that the code started can still be running afterward. Sofia therefore checks `/tasks` once the code has stopped, selects each leftover item, and presses `x` to stop it.